An outfit-sharing app receives posts made of a mirror selfie and a few lines of text. Its current filter reads only the text, so the developer spends evenings scrolling through photos by hand. Sometimes the problem appears only when a slogan on a shirt is read next to the caption below it.

This calls for multimodal support, meaning the ability to work with more than one media type. Needing it is a key indicator for choosing Claude over a traditional machine learning or rules-based approach to content moderation. Claude analyzes and interprets both text and images, so it suits environments where different media types have to be evaluated together.

Before building on the Claude API, the developer should assemble example posts to flag and to allow, treat the shirt-and-caption pairs as edge cases, and review the set to define the app's moderation categories.